**Routing Claude Office add-in telemetry per user**

Sending different users' OpenTelemetry traces to different collectors from the Claude Office add-in is a job for the bootstrap endpoint, which the customer hosts and which serves per-user configuration. Anthropic's Entra app offers no path for it, as the telemetry settings are absent from the extension attributes that app carries. The manifest can only name a single collector for the entire organization. The settings in question are the `otlp_*` keys: `otlp_endpoint`, `otlp_headers` and `otlp_resource_attributes`.